**How to Gather Email and Locate the Plan in `/pre-meeting`**

These steps follow the `/pre-meeting` skill of Claude for Financial Advisors, Anthropic's plugin of advisor workflows for Claude Cowork. They cover two of the skill's data pulls: client email and the household lookup on the planning platform.

*Email (for example Gmail or Outlook)*

1. Set the search period from the type of review. A quarterly review looks back roughly 3-4 months and an annual review about 12 months. For an ad hoc review, the skill leaves the period to whatever is appropriate.
2. Search for correspondence with the household's email address across that period.
3. Extract four kinds of information:
   - open requests or questions the client is waiting on;
   - commitments the advisor made, such as "I'll get you that Roth analysis";
   - life events mentioned, including a job change, new grandchild, home purchase, health or inheritance;
   - tone or sentiment, meaning anything that suggests concern or dissatisfaction.

*Planning platform (for example MoneyGuide)*

4. Leave identification to the subagent doing the pull, since the skill keeps identity inside this step.
5. Search by surname. According to the skill, MoneyGuide stores households surname first, and its search matches the start of the name.
6. If several households match, or the only match is a different household, return `IDENTITY MISMATCH` together with what the search showed.
7. If nothing matches at all, return `NOTHING FOUND` and name the surname that was searched.

The two pulls start from different keys: email starts from the household's address, and the MoneyGuide lookup starts from the household's surname.